The `cma-server` service in `docker-compose.yml` gives the self-hosted Claude Managed Agents server container only the variables named in its `environment:` list. A credential therefore needs its name in that list and its value in `.env`. A credential that is a file also sits beside `docker-compose.yml` and gets a line in the `x-server-mounts` list:

```yaml
- ./gcp-key.json:/etc/cma-server/gcp-key.json:ro
```

The path after the first colon, `/etc/cma-server/gcp-key.json`, is the file's location inside the container. It becomes the variable's value in `.env`, or the value of the setting that names the file. Run `docker compose up -d` afterward.